A developer productivity analyst has seen tools get installed by everyone and then abandoned within a month. She wants evidence that engineers keep returning to an AI coding assistant after the first try.

Ramp, a financial operations company, offers a data point about Claude Code. According to Anthropic's customer story on Ramp, many of Ramp's engineers used Claude Code daily and nearly 50% used it weekly. The story's headline states this as 50% weekly active usage across engineering. Anthropic presented the figure as a high retention rate, showing that engineers were increasingly adopting and benefiting from Claude Code. For her report, the analyst can record the body figure as "nearly 50%" weekly, note the rounded headline figure of 50%, and credit both to Anthropic's story about Ramp.